A pinned image, in the upgrade of a Claude Enterprise MCP tunnel, is one that you rebuilt on the new release and fixed to its new digest. The rebuild is required when you added a forward proxy's CA (certificate authority) to the images. On Docker Compose, pinning determines what happens to `PROXY_IMAGE` and `TUNNEL_CLIENT_IMAGE` in `.env`. Keep a setting whose image you pinned in the rebuild step, and set the new release's digest for any other image.